A support engineer at a university gets a vague report that Claude "broke" inside Outlook. She has the warning entry in her log tool but needs to know which part failed and whether a server request was involved.

That entry is a diagnostic log record from the Claude for M365 add-in, sent to the university's custom OpenTelemetry collector. Beyond the resource attributes, it can carry fields that narrow the cause. `component` names the part of the add-in that logged the record. `error_type` gives the add-in's error category, and `tool_error_type` gives the failure class for a tool. `exception.type` holds the error's name, usually its class name. `error_code` holds a code from Office or from the failed request, and `http_status` holds the status of a failed HTTP request; each of those two appears only when there is one. Filtering on `http_status` would surface the records tied to failed HTTP requests.